**What's the minimal Python to get keyword search running over a long document for RAG?**

The Claude Academy course "Building with the Claude API" does it in three moves with BM25 (Best Match 25), a popular lexical search algorithm: split the text into chunks by section, load every chunk into a BM25 store, and query the store.

```python
chunks = chunk_by_section(text)

store = BM25Index()
for chunk in chunks:
    store.add_document({"content": chunk})

results = store.search("What happened with INC-2023-Q4-011?", 3)
```

Each chunk goes in through `add_document` as a dictionary with a `"content"` key. The search then prioritizes sections that actually contain the query's terms, especially rare ones like the incident ID.